The head of a finance department keeps hearing that automated AI systems are mostly a tool for programmers, and she wonders whether her analysts have anything to gain. Anthropic's survey with the research firm Material, the basis of the 2026 State of AI Agents Report, found impact beyond engineering. Data analysis and report generation (60%) and internal process automation (48%) ranked among the highest-impact use cases for AI agents. Looking ahead from the December 9, 2025 publication, 56% of organizations planned to implement agents for research and reporting over the next year. The survey drew on over 500 technical leaders across industries and company sizes, and the 56% figure records a plan, not a finished rollout.